**Q: An alert fires at Anthropic. What does Claude do, and what is it not allowed to do?**

Claude starts reviewing the production logs, root-causing the bug and writing the post-mortem, and in some cases it writes the code change that fixes the bug. This incident response agent cannot deploy the fix automatically.

Deputy CISO Jason Clinton describes it in his July 21, 2026 article as a single-purpose system account agent with three permissions: it can write new docs, post in company channels, and access production logs. The fix needs to come from a separate agent-human reviewer system. Clinton's reason is containing the blast radius when pushing code into production, with one or more agents acting as checks on the other.